**Questions and answers on expected outcomes in the 2026 State of AI Agents Report**

**What outcome did organizations most expect from AI agents?**
In the 2026 State of AI Agents Report on claude.com, 44% of respondents expected increased efficiency or faster task completion over the next 12 months, more than for any other measurable outcome. Behind it were higher quality or accuracy of outputs (37%), improved customer satisfaction or experience (35%), improved employee productivity or capacity (34%), and cost savings or reduced operating expenses (32%).

**Did enterprises expect something different?**
They did on two outcomes in particular. Cost savings were expected by 40% of enterprises, compared with 31% of startups and small and medium-sized businesses (SMBs) and 27% of mid-market companies. Higher quality or accuracy was expected by 43% of enterprises, against 33% of startups and SMBs and 34% of mid-market companies. The report says cost savings come from reducing manual effort and avoiding expensive errors, and that enterprises are particularly positioned to capture them at scale.

**Which outcomes were expected least?**
Revenue growth or new revenue streams drew 29%, faster time-to-market for products or services 27%, stronger compliance or risk management 23%, and creation of new products, services or business models 19%.

**What does the report predict will follow from efficiency gains?**
As deployments mature, the report predicts, these gains will unlock categories of work that were not economically viable before. It names comprehensive competitive analysis, continuous documentation and proactive customer outreach. It also predicts that the organizations capturing the most value in 2026 will be pursuing opportunities that exist only because of compounding efficiency gains.